A logistics company keeps a saved list of GitHub repositories that Claude may use from Slack, and a nightly job sends it again. One repository was renamed, another took its old name, and the job didn't fail.

The job uses Update Bundle Repositories in the Claude Tag API (beta, Claude Enterprise organizations only). A Bundle is a set of access and instructions attached to Slack channels or workspaces. Former names are usually refused. If something else took the name and you may add it, five cases pass:

* The request also holds the renamed repository's current name.
* The list changed after the rename, so the Bundle stores the new name.
* Two renames happened with no stored-name update between them, and you send the middle name.
* The repository was deleted or transferred.
* The entry is `owner/*`, and another connected GitHub organization took the name.